**Using real work samples to tailor a Claude Cowork plugin**

A team that wants a plugin's output to follow the format and tone of its own documents can hand Claude recent examples and say which skill should change. In the Cowork task opened by clicking Customize on an installed Claude Cowork plugin, such a request could read: "Here are our last three red-lined NDAs. Update the /nda-triage skill in this plugin so the format and tone match these." The red-lined NDAs serve as the base, and the target is the `/nda-triage` skill.